`roles`, a field of an `auth.issuers` entry on a self-hosted Claude Managed Agents server, maps a single sign-on caller's groups to a role. It's a list of `group` and `role` pairs, and each role is `admin`, `developer` or `user`. A group matches exactly, or as a pattern in which `*` stands for any run of characters and `?` for one character. The highest matching role wins.

```yaml
roles:
  - group: platform-admins
    role: admin
  - group: "eng-*"
    role: developer
```